A substitute picks up a colleague's science plan ten minutes before the bell and finds three capital letters beside an activity with no hint of what they stand for. She has no time to search for the meaning.

Plans made with the `k12-lesson-plan-creation` skill are required to avoid this. The skill, included with Claude for Teachers and published in the anthropics/k12-teacher-skills repository on GitHub, has an output contract that says to spell out framework names in every teacher-facing document. Its example is to write "Science and Engineering Practice" and not a bare "SEP." The reason given is that a teacher should never need to look up an acronym. Because the rule covers every teacher-facing document, it applies to the lesson plan and also to the observation template, where the teacher notes what each student did.